**Q: Building a little docs helper in Go. A user types "How do I authenticate?" and my lookup finds the right sentence. What does the actual call to Claude look like?**

Send one user message with two blocks: the retrieved passage as a search result first, then the question as a text block. With the Anthropic Go SDK and Claude Opus 5.6:

```go
response, err := client.Messages.New(context.Background(), anthropic.MessageNewParams{
    Model:     "claude-opus-5-6",
    MaxTokens: 16000,
    Messages: []anthropic.MessageParam{
        anthropic.NewUserMessage(
            anthropic.ContentBlockParamUnion{OfSearchResult: &anthropic.SearchResultBlockParam{
                Source:    "https://docs.example.com/auth",
                Title:     "Authentication",
                Content:   []anthropic.TextBlockParam{{Text: "Send the API key in the Authorization header."}},
                Citations: anthropic.CitationsConfigParam{Enabled: anthropic.Bool(true)},
            }},
            anthropic.NewTextBlock("How do I authenticate?"),
        ),
    },
})
if err != nil {
    log.Fatal(err)
}
```

The `search_result` block carries the text your lookup found. Cited text comes back on each response `TextBlock`'s `Citations`.